**Prefilled responses in the Claude API**

A prefilled response, or prefill, is a partial assistant message that the developer writes so that Claude continues from it. Support for prefill on the last assistant turn ends starting with Claude 4.6 models and Claude Mythos Preview. When a request to one of these models ends with a prefilled assistant message, the Claude API returns a 400 error.